Saving a service's first credential can give Claude access to that service across all of an organization's Slack workspaces and channels at once. This happens when the credential is added from the **Claude's connectors** tab of Claude Tag, Anthropic's Claude app for Slack channels: it is switched on everywhere as soon as the save completes. Limiting where it applies is therefore a decision to make ahead of time, not afterward. These credentials matter because, inside a channel, Claude's sign-ins to outside tools go exclusively through Claude Tag connectors.